People can edit some Bundles in claude.ai that never turn up when the Claude Tag API lists Bundles. Asking the API, a beta for Claude Enterprise organizations only, for one of them gets `404` even though the Bundle exists. The explanation is that Claude Tag manages these Bundles for itself. The Bundle that Claude Tag creates for an individual channel, known as the channel's own Bundle, is one of them.